Bito is a company that builds AI agents for software development and runs them on Claude, the model family made by Anthropic. Anthropic's Claude Platform case study on Bito says that more than 100,000 developers around the world use these agents. The work they support covers three stages of a developer's job: writing code, reviewing it and shipping it.